**Q: We're deciding how much to lock down before turning on PR Steward. Which risky GitHub actions are our job to control rather than Anthropic's?**

For PR Steward, the agent that works on your open pull requests, Anthropic's service in an Anthropic-hosted environment allows requests such as merging, turning on auto-merge, force-pushing, pushing to a branch other than the pull request's, and dismissing a review. You control these with GitHub's branch rules. That control only exists on the branches that have rules, so a branch you never protected gets nothing from them. Permission rules and auto mode's check also run on commands that merge, turn on auto-merge, or force-push, but a differently written command can pass both, so add rules to each branch you care about.